**Q: While parsing remote session transcripts from the Claude Compliance API, I hit a `text` block with nothing in it and `added_as_context: true`. My read is that the content was withheld on purpose and my parser didn't drop it. Correct?**

A: Yes, that is documented behavior of `GET /v1/compliance/apps/sessions/remote/{claude_remote_session_id}/messages`. Claude's apps add some notes for the assistant to a user's message without showing them to the user. Some of these notes are withheld from the transcript, and such a `text` block is returned empty with `added_as_context: true`. The withholding does not cover everything the apps add. Other added text is returned in full, so you can still find app-added text in a transcript.